**Searching for a permission that does not exist**

A developer of a tabletop-campaign planner is adding a sidebar that lists each strand of an agent run, follows it live and offers a button to put it away. She searches the IAM permission names for "thread" and finds nothing.

Claude Models on Google Cloud (Anthropic managed) defines no permissions specific to threads, and the session permissions govern them. Everything the sidebar reads needs `sessions.get`, held by all three predefined roles:

```
GET /v1/sessions/{session_id}/threads
GET /v1/sessions/{session_id}/threads/{thread_id}
GET /v1/sessions/{session_id}/threads/{thread_id}/events
GET /v1/sessions/{session_id}/threads/{thread_id}/stream
```

The button calls `POST /v1/sessions/{session_id}/threads/{thread_id}/archive`, and that route needs `sessions.archive`. Only `roles/claude.user` and `roles/claude.admin` include it. Under `roles/claude.viewer` the sidebar loads normally, but pressing the button returns an HTTP 403 error.